Everything in a seed-catalog retailer's cluster is synced automatically by Argo CD, including the trial-era link from Claude to the stock database. Staff have moved to a replacement, and the platform engineer wants the old one gone.

For an old Claude Enterprise MCP tunnel marked "This is a beta tunnel" under Argo CD, turning off automated sync comes first. The engineer then runs the two `kubectl` commands from the Helm procedure, leaving out `helm uninstall` and the `&&` before it:

```bash
kubectl -n mcp-tunnel scale deployment/mcp-tunnel --replicas=0
kubectl -n mcp-tunnel wait --for=delete pod --timeout=330s \
  -l app.kubernetes.io/instance=mcp-tunnel,app.kubernetes.io/component=gateway
```

When the pods are gone, deleting this install's Application finishes the removal. Each install of the old tunnel gets the same treatment under its own name (`mcp-tunnel` by default), and anything that names `mcp-tunnel-3` acts on the new install.